To measure throughput, bulk latency, precision latency, or maximum bandwidth for one of nine targets (RDMA, Compress, AES-GCM, SHA, DMA, EC, Ethernet, Comch, or GPUNetIO), the thing to run is `doca_bench`. The version condition is DOCA 2.7.0 or newer. In the NVIDIA DOCA plugin on the Claude marketplace, the skill that runs it is doca-bench.